The `role` parameter of an Admin API invite sets the organization role that a person receives on accepting. For Claude Console organizations it takes four values: `user`, `developer`, `billing`, and `claude_code_user`. The `admin` role is not among them, because it can only be granted in the Console. In the Anthropic Python SDK (`anthropic>=1.1.0`), the value is passed to `invites.create()` on an admin-authenticated client:

```python
invite = client.beta.organization.invites.create(
    email="new.teammate@example.com", role="developer"
)
```